A developer at a regional credit union is writing an audit job for its Claude-based member support assistant. The job pulls records of Anthropic access events and hashes each one with the language's default JSON serializer, and no hash ever matches the signed record.

The record in question is the Access Transparency transparency log, a beta feature that eligible customers read through the Claude Compliance API. Each event is committed to the log as a leaf entry with a precise layout: one schema-version byte, followed by canonical JSON as defined by RFC 8785 (JSON Canonicalization Scheme). The JSON holds only the fields of that leaf version, a fixed set in which each field is either required or optional. The values come from the event exactly as the Activity Feed (`GET /v1/compliance/activities`) serves it. The job should select those fields, canonicalize them under RFC 8785, and prepend the version byte before hashing.